**`@claude review always` does not automate reviews for forks**

In Claude Code Review, `@claude review always` normally starts a review and subscribes a GitHub pull request to push-triggered reviews. Pull requests from forks are an exception. On those, each review still has to be requested by commenting `@claude review`, even after someone has posted `@claude review always`. The commenter needs write access to the base repository.